Priya, an engineering manager, wants a quick look at which bugs her team's automated fixer has picked up today and what it said about each. She asks a developer why she can't open that list from her own laptop.

The fixer is the Sentry autofix quickstart, built on Claude Managed Agents. Its host server answers `GET /` with a list of the fixes that the running process has started, including the agent's summary of each one. That route has no auth, so anyone able to reach it could read those summaries. For that reason the server binds loopback by default, which means it accepts connections only from the machine it runs on. Priya can view the list on that machine. To reach it from elsewhere, the team would first need to put auth in front of it, since the README says to keep `HOST` on `127.0.0.1` otherwise.